**I'm building a settings screen that should say either "no such model" or "you don't have this model". Which Claude API field separates them?**

None does. The Claude API sends an identical response in both cases: HTTP 404, error type `not_found_error`, and a message that begins with `model: <id>`, where `<id>` is the model ID you sent. This is by design, as the API does not reveal whether a model exists to a caller who cannot use it. Your screen needs one combined message, along the lines of "model not found or not available to your organization". To steer users toward valid choices, call `GET /v1/models`, which shows the models your organization can use.